**Q: What's the usual minimal toolset for having Claude edit a repo and check its own changes against the test suite?**

Two Anthropic-provided tools cover it on the Claude API: the text editor tool and the bash tool. The text editor reads and modifies files, and bash runs your tests and build commands. Together they support the canonical software-development loop, in which Claude inspects the code, makes an edit, runs the tests, and repeats.

```json
{
  "tools": [
    { "type": "text_editor_20250728", "name": "str_replace_based_edit_tool" },
    { "type": "bash_20250124", "name": "bash" }
  ]
}
```

Note that the text editor's `name` is `str_replace_based_edit_tool`. Both tools are client-executed, so your application decides which files and commands are reachable. For untrusted code, add a constrained working directory and a command allowlist.